Anthropic delivers Claude Managed Agents webhooks to HTTPS URLs on port 443 with a publicly resolvable hostname. The address that the hostname resolves to when the connection is made also matters. Should it turn out to be a non-public IP at that moment, the endpoint is switched off right away. The recorded `disabled_reason` in this case is `auto-disabled: endpoint URL resolved to an invalid address`.